**Q: My guess is that an auto-renewal clause can be perfectly enforceable and still deserve a red flag in a SaaS review. Does claude-for-legal handle it like that?**

It does. The saas-msa-review skill in Anthropic's claude-for-legal repository rates every SaaS-specific finding on two axes, legal risk and business friction. It says that data-exit, auto-renewal and price-escalation findings are the ones most likely to be 🟢 on legal risk (Low) and 🔴 on business friction (Blocks deals). The clause is enforceable, but it is the reason a customer can't leave or a renewal surprises finance. Claude is told to surface such findings at the business-friction severity, not the legal one.